**Which screen confirms the ZDR copy finished?**

*Terse version: new internal org for EFS, portal promised a ZDR copy, need proof it arrived. Where?*

Look in the Claude Console. Enterprise Frontier Safeguards (EFS) is in beta, and the check for Legacy zero data retention (Legacy ZDR) in a newly created internal organization, the one your staff use, takes three steps:

1. Switch to the internal organization in the Console.
2. Reload its Data retention page at https://platform.claude.com/data-controls/retention.
3. Read the value under **Policy for new workspaces**.

**Anthropic managed** means that Legacy ZDR isn't on yet, and requests sent from the organization are still retained. **Legacy ZDR** takes its place once the copy is on. Should it never turn on, raise it with your Anthropic account team.